A trainer is writing an onboarding guide for junior advisors who will review portfolios in Claude. She has documented the analysis and portfolio functions and wants to be sure she has not missed the remaining ones, such as those for searching or getting links.

The marketplace listing for the BlackRock Advisor Center connector, which brings Advisor Center 360° insights and analytics into Claude, shows six more tools beyond its analysis, portfolio, and model tools:

```
search_products
search_securities
build_comparison_link
get_advisor_center_link
get_analysis_date
acknowledge_terms
```

Two begin with search, two end in link, one refers to the analysis date, and one refers to acknowledging terms. The listing presents them by name only, so her guide copies the identifiers exactly. She also adds the listing's limit: the connector does not provide investment advice, recommend trades, or place them.